**Is Helm 4.0 safe for Managed Agents sandboxes on GKE?**

Not on Google Kubernetes Engine (GKE) 1.36.3-gke.1767000 or later, where the sandbox chart for self-hosted Claude Managed Agents can reject any Helm from 4.0.0 up to 4.1.0. Pick Helm 3, or 4.1.1 and above, for the 0.20.0 upgrade. Cluster upgrades carry their own danger of broken sandboxes. Hold them, and practice the steps for your GKE version, whenever the cluster or the sandbox chart remains on `v1alpha1`.